**Q: I shortened my prompt, timed one Claude API call, and it came back faster. That's a win, right?**

Not yet. Your timing tells you about the wait and nothing about whether the answers are still good. Timing one request shape is a reasonable way to see the speed effect of a shorter prompt, but the change must also pass your project's eval, the test set that scores answer quality, before it counts as a win. A win needs both halves on your own workload: the eval shows that quality held, and a measurement shows that the wait fell. Until the eval has run, label your result "quality not checked". If the project has no eval, the change remains a proposal.